On Claude Models on Google Cloud (Anthropic managed), the IAM role of a self-hosted Claude Managed Agents worker has project-wide scope: it applies to every workspace in the Google Cloud project. Managed Agents is in beta on this platform, and the worker authenticates with the platform's credentials instead of the environment service key. Because the role covers all of the project's workspaces, creating separate workspaces in that project doesn't limit what the worker can reach.